With prompt caching turned off, Anthropic recorded a 92% cost reduction on a 25-question data task after changing how Claude handled the files. Speed improved as well, and every one of the 25 questions was answered correctly, where only 7 had been before. The change was to process the data files through code execution, one of the Claude Platform cost levers whose measured effect on quality was a gain.